**Am I right that `/code-review` in Claude Code moved out of the main conversation at some point, and that deep research stopped starting by itself?**

Both are true, and both changes shipped in Claude Code 2.1.218. That version made `/code-review` run as a background subagent. As a result, the review work no longer fills your conversation, and the command keeps stacked slash commands as its review target.

In the same release, `/deep-research` was changed to start only when it is invoked manually. Claude no longer launches it on its own, so you run the command yourself when you want it.